A developer's real-estate listings project began with one agent file. It now has two agents, a skill, an environment, a memory store, and a deployment, and she has been syncing them one command at a time.

`ant apply` (`ant` CLI 1.30.0 or later) accepts a directory as well as a single file. From the repository root, she applies the entire project:

```bash
ant apply .
```

In an interactive terminal, the command shows its plan and waits for approval. It creates the Claude API resources in dependency order, so she no longer has to remember which one comes first.

Afterward, `claude-lock.json`, the lockfile that records each resource's ID, holds an entry for every file in the project. She commits it, and later runs update those same resources.